# Timeline: when verification happens in k12-check-for-understanding

The `k12-check-for-understanding` skill, published in Anthropic's GitHub repository `anthropics/k12-teacher-skills`, builds a formative check of one to three items for a math standard. It produces two files, a student handout and a teacher guide. Its reference file `references/verification.md` fixes the order in which those files are tested.

**While items are being composed.** Verification has not started. If Claude opens the reference at this point, the skill says it is early and should finish both files first.

**Once both files exist in `$OUTPUT_DIR`.** This is Step 6. Claude is told to read the reference in full and to work from the text of the saved files. The skill's reason is that an author already knows which answer was meant, so a keyed item with two correct answers looks fine. Reading the item back as text and writing things down counter that.

**If a subagent is available.** The subagent gets the student handout alone, with no key, no guide and no context. Its job is to answer each item and report every choice it can defend.

**Running the gates.** Two checks, Gate A (exactly one defensible answer) and Gate B (every wrong choice is reachable by a student's reasoning), are run on every item.

**After the gates.** Claude fixes what was found, rewrites both files in place in `$OUTPUT_DIR`, and runs the gates again on whatever changed, because a repaired question can break a wrong choice that worked before. An item that fails again is replaced instead of being patched a second time.

**Delivery.** The corrected version is the first one the teacher sees. The checking itself stays out of view: the skill forbids narration such as "I checked and found…".